To learn the follow-ups from a client call, a Claude Code user can ask Claude "What action items came out of my call with [client name]?" Email is reached the same way, with "Search my emails for discussions about the API integration project". For meetings, two sample requests are "Find all meetings with the engineering team this month" and "What did we discuss in last week's product meeting?" These natural-language prompts come from the marketplace listing for the Circleback plugin, and they apply after that plugin has been connected.